Dana runs IT for an architecture firm on a Claude Team plan and wants each designer's role to follow their group in the firm's Identity Provider (IdP). She has matched most groups to roles and is tempted to save now and finish later.

She is using group mappings, which Claude and Claude Console organizations can combine with just-in-time (JIT) or SCIM provisioning. Team plans support JIT only. Order matters at the end of the setup. Every user who needs access must be in the appropriate IdP groups before the configuration is saved, and those users should already be assigned to the Anthropic application in the IdP from when single sign-on was enabled. Dana first finishes the group assignments, then verifies under User provisioning in Organization settings > Organization and access that all necessary groups are mapped to the appropriate roles and seat types. Only then does she click "Save changes."